On Tom's rendered company slide, the last bullet in one box is clipped and a label runs into a chart. Should he rewrite the text, shrink it, or move things around? The fsi-strip-profile skill from the investment-banking plugin in Anthropic's anthropics/financial-services repository, which creates strip profiles (company profile slides for deal materials), sets an order for fixing any overlap or cutoff immediately. First, reduce the font size by 1-2pt. Second, shorten the text by abbreviating or removing less critical information. Third, adjust element positions or container sizes. After the fix, the slide is re-rendered and verified again, and work does not proceed until all text fits cleanly. For Tom's slide, a slightly smaller font is the first thing to try.